Having a batch price listed does not mean a model is still active. The highest figures in the Message Batches API price list, $7.50 per million input tokens and $37.50 per million output tokens, belong to two retired Claude models. The one exempt from retirement on both Bedrock and Claude Models on Google Cloud (Google managed) is Claude Opus 4.1. The one whose only exemption is Claude Models on Google Cloud (Google managed) is Claude Opus 4.